A site administrator would like the morning report waiting before anyone arrives, but she wonders who signs off on a job that runs while everyone is asleep.

In Anthropic's Claude for Manufacturing plugin, the `daily-production-report` skill is step 2 of Chain 3, "Morning plant pulse (scheduled)." A chain is a sequence of skills, and here the report follows `data-consolidate`, which supplies the consolidated dataset it reads.

Chain 3 is the plugin's only scheduled chain. It is read-only throughout, and that is why it needs no approval gate, the pause for a person's consent that comes before a change. The report skill reads, computes, prices and proposes, and it writes nothing to any system of record.

One limit matters to the administrator: the trigger belongs to the host, not the plugin, and the skill tells Claude never to say the report has been scheduled.